**How to Measure the Business Effect of Routing Tickets with Claude**

Some goals for a Claude-based ticket routing system are improvements over earlier performance, so they need figures from before the rollout. Others are levels to reach. These steps cover both kinds.

1. **Agree on criteria with the support team.** Define success together, using measurable benchmarks, thresholds, and goals. One family of criteria is specific to LLM routing: classification consistency, adaptation speed, multilingual handling, edge case handling, bias mitigation, prompt efficiency, and explainability score. The metrics in the remaining steps can be useful with or without an LLM.

2. **Record agent productivity before and after.** Track tickets resolved per agent per day or per hour. Aim for a 10–20 percent improvement once the new routing system is in place. An agent who resolved 30 tickets a day would then resolve 33 to 36.

3. **Compare cost per ticket.** Calculate the average cost of resolving one ticket. Benchmarks vary widely, but many organizations aim for a reduction of 10–15 percent after improving their routing.

4. **Time whole resolutions.** Average handling time runs from the start of a ticket to its finish. Many organizations try to keep it under 24 hours for non-critical issues, though benchmarks differ widely by industry and complexity.

5. **Survey customers.** Customer satisfaction (CSAT) scores often come from post-interaction surveys. Aim for 90 percent or higher; top performers often reach at least 95 percent.

6. **Count what never reaches the router.** The self-service deflection rate is the percentage of potential tickets that self-service options resolve before they enter the routing system. A higher rate indicates effective pre-routing triage. Aim for 20–30 percent, noting that top performers reach 40 percent or more.